A commercial print shop wants a spare box to back up Claude's path to its job-tracking tools. The developer needs to know which settings to fill in, and notices that the box already has a folder called `mcp-tunnel`.

That folder matters. If the host already runs a tunnel stack from a directory named `mcp-tunnel`, an added Docker Compose host for a Claude Enterprise MCP tunnel needs another install name. The same name replaces that stack's containers and can overwrite its files.

The `.env` file holds four values, all taken from the first host's file:

```bash
TUNNEL_ID=tnl_01...
TUNNEL_DOMAIN=abc123.tunnel.anthropic.com
PROXY_IMAGE=us-docker.pkg.dev/anthropic-public-registry/images/tunnel-gateway@<gateway-digest>
TUNNEL_CLIENT_IMAGE=us-docker.pkg.dev/anthropic-public-registry/images/tunnel-client@<client-digest>
```

`TUNNEL_ID` and `TUNNEL_DOMAIN` identify the tunnel. `PROXY_IMAGE` names the `tunnel-gateway` image by digest, and `TUNNEL_CLIENT_IMAGE` names the `tunnel-client` image by digest.